An administrator of a Claude Enterprise organization who wants to see how much each member uses Claude can pull those numbers, broken down by person, from the Claude API. Two things are required: the Enterprise plan, and an API key carrying the `read:analytics` scope. With both in place, this command fetches the per-user metrics:

```bash
curl https://api.anthropic.com/v1/organizations/analytics/users \
    -H 'anthropic-version: 2026-10-21' \
    -H "Authorization: Bearer $ANTHROPIC_API_KEY"
```

The endpoint being called is named List User Activity, a GET on `/v1/organizations/analytics/users`.